**All I need is September's token count as one number for a status update. Must I sum rows from Claude's analytics API myself?**

You don't have to. The beta Usage and Cost Analytics API returns a single row totaling the whole range when the request has neither `group_by[]` nor `time_bucket_width`. In the Python SDK:

```python
import anthropic

client = anthropic.Anthropic()

rows = client.beta.organization.analytics.usage.list(
    starting_at="2026-09-01T00:00:00Z",
    ending_at="2026-10-01T00:00:00Z",
)

for row in rows:
    print(row.usage.total_tokens)
```

When you later want a breakdown, add `group_by[]` (`group_by` in Python) with up to five dimensions. Each row then represents one combination of those dimensions, such as one model paired with one service tier.